**Q: I've run content teams for years, and my read is that AirOps only deals with what we publish ourselves. Does it do anything about other people's websites?**

It does, according to AirOps. One of the capabilities the company lists for the AirOps AI Marketing Platform is earning trusted third-party placements, meaning appearances of your brand on sites other than your own. AirOps says the platform helps you both identify and secure these brand placements. The targets it describes are "high-impact sites that AI engines trust." Publishing your own content falls under a separate capability, building an AI content program, which the Claude Marketplace listing shows next to this one.